**Getting claims into the id_token from Okta**

A Claude apps gateway needs the `email` claim for Claude Code developers who sign in, and it can optionally use `groups`. With Okta, where you arrange this depends on the issuer. An issuer URL like `https://example.okta.com/oauth2/default` identifies a custom authorization server, and in that case the change is made on the server itself: set it up so that the id_token carries `email` and, if wanted, `groups`.